Bug reports for Dmitri's Claude Code slash command often turn out to be typing slips: someone transposed two letters, got nowhere and gave up. He wants the command to recover from these mistakes.

A "forgiving" command appears in the marketplace-considerations reference of the command-development skill (plugin-dev plugin, anthropics/claude-plugins-official) as a way to anticipate user mistakes. It inspects `$1`, the first argument, for common typos and displays help instead:

```
if [ "$1" = "hlep" ] || [ "$1" = "hepl" ]; then
  Did you mean: help?

  Showing help instead...
  [Display help]

  Exit.
fi
```

A second check handles options the command does not recognize. It reports the error, suggests valid options with the most similar one marked, points to the `help` argument and exits:

```
  ❌ Unknown option: $1

  Did you mean:
  - valid-option1 (most similar)
  - valid-option2

  For all options: /command help
```

The names `valid-option1` and `valid-option2` are placeholders for Dmitri's real options.